**URL, base64, file ID... how do I decide which to use for a PDF in the Messages API?**

Begin with your platform, because it determines which source kinds are available at all. Amazon Bedrock, for example, takes base64 only. Whichever you choose, the PDF goes in a `document` content block, and the block's source is one of three kinds:

- **URL:** the PDF is hosted online.
- **Base64-encoded data:** the PDF is on your local system or has no URL.
- **Files API `file_id`:** the PDF is large or will be used repeatedly, so you upload it and then reference its ID.

Among the kinds your platform allows, the choice comes down to where the file lives, how big it is, and how often you send it.